**Q: For exhaustive switches in the Anthropic TypeScript SDK, I assume the default branch should throw when it meets a union member it doesn't recognize?**

That is one of the common mistakes named in the CLAUDE.md of anthropics/anthropic-sdk-typescript: "Throwing on an unknown union member." The guide says to handle the known cases in a `switch` and, where a missed member would cause a bug, to end it with this line:

```ts
default: checkNever(value)
```

`checkNever` comes from `src/internal/utils/values.ts`. It takes a `never`, so the code stops compiling when a known member is left unhandled. At runtime it does nothing, which means an unknown member reaching that branch raises no error.